**Isn't `max_retries=10` all the retry logic I need?**

*I build my Claude Managed Agents (beta) client with it in Python and figured tool results were covered.*

Anthropic's reference custom tool loop (Python 3.11+, `anthropic` 2.19.0+) uses that setting and adds a second layer. Its helper repeats `sessions.events.send` every 10 seconds for as long as the error is 408, 409, 429 or 5xx:

```python
sessions = AsyncAnthropic(max_retries=10).beta.sessions

async def send(event) -> None:
    while True:
        try:
            await sessions.events.send(session.id, events=[event])
            return
        except APIError as error:
            status = getattr(error, "status_code", None) or 500
            if status in (401, 403):
                raise
            if status < 500 and status not in (408, 409, 429):
                print(f"Send refused, so dropping it: {error}")
                return
            await asyncio.sleep(10)
```

The `or 500` fallback matters: an `APIError` carrying no status code is treated as a 500 and retried. A 401 or 403 is raised, and other refusals below 500 drop the event.